`ctx.toolUse?.id ?? "-"` yields the call ID, or a dash when there is none, inside a TypeScript hook for the beta browser toolset in Anthropic's TypeScript SDK. The hook is a protected async override of `execute` on your driver subclass, and it awaits the parent. `BetaToolsetCallContext` comes from the helpers path, while the member name and input types come from the resources path. Disable members that `MyBrowser`, your driver, can't serve in `configs` first.

```typescript
import type { BetaToolsetCallContext } from "@anthropic-ai/sdk/helpers/beta/toolsets";
import type {
  BetaBrowserMemberInput,
  BetaBrowserMemberName
} from "@anthropic-ai/sdk/resources/beta";

class LoggedBrowser extends MyBrowser {
  protected override async execute(
    ctx: BetaToolsetCallContext,
    name: BetaBrowserMemberName,
    input: BetaBrowserMemberInput
  ) {
    const result = await super.execute(ctx, name, input);
    console.log(`${ctx.toolUse?.id ?? "-"} ${name}`);
    return result;
  }
}
```